The meeting endpoints under the Dashboards tag of the Zoom Accounts API are all `GET` requests, as listed in the Zoom plugin for Claude. QoS in these paths stands for quality of service.

```
/metrics/meetings                                               list meetings
/metrics/meetings/{meetingId}                                   meeting details
/metrics/meetings/{meetingId}/participants                      list participants
/metrics/meetings/{meetingId}/participants/qos                  list participants' QoS
/metrics/meetings/{meetingId}/participants/{participantId}/qos  one participant's QoS
/metrics/meetings/{meetingId}/participants/satisfaction         post-meeting feedback
/metrics/meetings/{meetingId}/participants/sharing              sharing/recording details
```

The post-meeting feedback operation has the ID `participantFeedback`.